A hobbyist building search over her club's archive counts how many query words each passage contains. Passages full of "a" and "the" float to the top, so she has started hand-writing a list of words to ignore.

BM25 (Best Match 25), a lexical search algorithm covered in the Claude Academy course "Claude with Amazon Bedrock", handles this through weighting. It counts how often each term appears across all documents and gives less frequent terms higher importance scores. Rare terms such as "INC-2023-Q4-011" therefore matter much more for relevance than common words like "a" or "the".

The course's example query is "a INC-2023-Q4-011". The term "a" has frequency 5 and gets low importance, while "INC-2023-Q4-011" has frequency 1 and gets high importance. BM25 then favors chunks containing more instances of the higher-weighted term.